To keep a flawed math item from reaching a teacher, Claude is instructed to run two gates, A and B, on every item in a formative check, repair anything that fails and rewrite the files before handing them over, without describing any of this to the teacher. The timing is Step 6: both the student handout and the teacher guide exist, but neither has been shown. These instructions are in `references/verification.md`, part of the k12-check-for-understanding skill in Anthropic's anthropics/k12-teacher-skills repository on GitHub, and Claude reads that file in full at that step.